A teacher planning a data literacy course needs more than individual datasets. He wants to find portals worth showing his class, get figures on a whole catalog, and discuss quality. CKAN MCP Server, an MCP server in the Claude marketplace for CKAN-based open data portals, includes six tools whose names point to such tasks:

- `ckan_find_portals`
- `ckan_status_show`
- `ckan_catalog_stats`
- `ckan_analyze_datasets`
- `ckan_get_mqa_quality`
- `ckan_get_mqa_quality_details`

For finding portals, the matching name is `ckan_find_portals`, and for catalog figures it is `ckan_catalog_stats`. Quality has a pair of tools, `ckan_get_mqa_quality` and `ckan_get_mqa_quality_details`, the second with "details" added to the name. The remaining two are `ckan_status_show` for status and `ckan_analyze_datasets` for dataset analysis. All six sit alongside the server's search, DataStore, organization, group and tag tools in a listing of 20 at claude.com/marketplace/plugins/ckan-mcp-server.